With **Span content** set to **Full content**, a Claude OpenTelemetry destination offers a per-span cap on content under **Advanced** in its **Traces** section. The Claude Console prefills a value based on the chosen **Provider**. Clear it to let the Claude API send as much as it allows, or adjust it to match what your observability platform accepts. This optional cap is called **Maximum content size in MB**.